**I'm fairly new to Go and my calls to Claude aren't doing what I expect. Does the Anthropic library have anything built in for troubleshooting?**

Yes. The Anthropic Go SDK has a request option, `option.WithDebugLog(nil)`, that can help while you debug. A request option is a value from the SDK's `option` package that adjusts how requests are configured, and you can hand one either to the client or to a single call.

```go
// On the client
client := anthropic.NewClient(option.WithDebugLog(nil))

// Or on one request
message, err := client.Messages.New(context.TODO(), params, option.WithDebugLog(nil))
```

In the second form, `params` is the `anthropic.MessageNewParams` you were already sending. Import `github.com/anthropics/anthropic-sdk-go/v2/option` to use it.